A marketing agency on a Claude Team plan runs two projects in the Claude Console organization linked to its plan: a client-facing caption writer and an intern's experimental research agent. Last month the experiment consumed most of the plan's included API credits. The lead developer is sketching a homemade counter to shut it off.

In an organization linked to a Max, Ultra, or Team plan, every use of a covered product (the Claude API, Claude Managed Agents, the Claude Agent SDK, and the playground) draws on one shared balance. A busy project therefore leaves less for the others.

Claude Platform offers a cap at the workspace level. The developer gives the research agent its own workspace in the organization and sets a spend limit on that workspace. The agent still draws from the common balance, but its spending is capped by that limit.